**Q: Where should the try/except go when I process Claude's browser use calls in Python? Wrapping the whole loop leaves calls unanswered.**

Wrap only the handler call, and remember the failure in a flag. For `browser_toolset_20260801` with the Python SDK:

```python
NOT_EXECUTED = "Not executed: an earlier action in this turn failed."

def process_tool_calls(response):
    tool_results = []
    failed = False
    for block in response.content:
        if block.type != "tool_use" or block.toolset_name != "browser":
            continue
        result = {
            "type": "tool_result",
            "tool_use_id": block.id,
            "toolset_name": "browser",
        }
        if failed:
            result["content"] = NOT_EXECUTED
            result["is_error"] = True
        else:
            try:
                result["content"] = handle_browser_action(block.name, block.input)
            except Exception as err:
                result["content"] = f"Error: {err}"
                result["is_error"] = True
                failed = True
        tool_results.append(result)
    return tool_results
```

`handle_browser_action` is your own dispatcher, returning a string or a list of content blocks. After an exception the loop keeps going, so remaining blocks get the "Not executed" error. If you declare other tools, route them at the `continue` check.